A finance intern building a report asks Snowflake, over its HTTP interface, to format dates nicely by changing a session setting. The results still come back with values such as `"18262"` in the date column, and she assumes the setting was misspelled.

The setting is doing what it is meant to do. The Snowflake SQL API v2 reference in the snowflake-api skill of Anthropic's claude-tag-plugins repository explains that `DATE_OUTPUT_FORMAT`, `TIME_OUTPUT_FORMAT` and `TIMESTAMP_*_OUTPUT_FORMAT`, which follow the account default unless set, only affect cast-to-string. They do not change the raw encoding of cells in the response's `data[]` array.

In that raw encoding a `date` cell is integer days since epoch as a string, which explains `"18262"`. To get the chosen format, the value has to be cast to a string in the SQL; otherwise she decodes the raw value herself.